"APIs vs MCP Routing" is a guide in the partner-built Zoom plugin, a Claude plugin for planning, building and debugging Zoom integrations. It belongs to the plugin's general skill and sits in Anthropic's knowledge-work-plugins GitHub repository at `partner-built/zoom-plugin/skills/general/use-cases/apis-vs-mcp-routing.md`. The guide helps settle one question: whether a request should be routed to Zoom APIs, to Zoom MCP (Model Context Protocol), or to both.